"Behavioral data is stronger than stated preferences." That ranking is the reason Claude is told to separate users' statements from their actions when working through interviews, surveys and feedback. What a participant reports preferring counts for less as evidence than what the participant actually did. The rule appears among the tips of the synthesize-research skill, which belongs to Anthropic's product-management plugin.